`media-erasure` is the exception among the IAM roles during a key switch on an Amazon S3 bucket used for Enterprise Frontier Safeguards (beta) customer-owned storage on Claude Platform. If you created the roles with your own tooling, let each of the remaining roles use the new KMS key. Look inside the `transcripts` and `review` roles as well: wherever their write conditions name the key, those conditions are part of the update.